Checking that a Claude user is 18 or over is handled by an outside company. A person whom Anthropic asks to verify their age before continuing with Claude, the consumer product, goes through one of two third-party age verification providers. One is Yoti and the other is Persona, and a link in the notification email leads to the verification.